**Q: My Console Admin API key can't manage OpenTelemetry destinations in our Claude organization, and the tool I'm using accepts nothing but API keys. What credential should I give it?**

Give it a personal key or a service account key that's scoped to the organization. An admin must also have **Allow API keys to perform sensitive actions** turned on in the Claude Console, since by default no API key can make these Admin API requests.

An access token is the first choice wherever a tool can send one. The same advice covers everything a Console Admin API key remains barred from with the setting on: setting a workspace's External Storage or human review, managing OpenTelemetry destinations and the workspaces they cover, and sending `data_controls` requests.